Dec 22, 2026 and January 2027 are the two milestones for a QuickBooks connector that is leaving Claude. On the December date the connector will be taken out of the directory, and in the following month it will no longer work. Both dates come from the marketplace listing of the connector in question, which carries the name "[Retiring] Intuit QuickBooks".